While reviewing a teammate's pull request for a remote fitness-coaching site, a senior engineer notices that the object controlling camera and audio is fetched right after setup, before the user has entered the call. He wants to know whether that is allowed.

According to the session join pattern example in the Zoom plugin (partner-built, in the anthropics/knowledge-work-plugins repository), it is not. In the Zoom Video SDK for web, `client.getMediaStream()` must only be called after `client.join()` has completed. The example states this as a key point on stream timing: "ONLY call `getMediaStream()` after `join()` completes". Because `join()` is awaited, the fix is to move the stream call below that `await`:

```javascript
await client.join(topic, signature, userName, password);

// Step 4: Get stream (ONLY AFTER JOIN!)
stream = client.getMediaStream();
```

Here `signature` is the Video SDK JWT from the server.